# Code review: a team usage query against Get Project Usage

A pull request adds this call to the Claude API's Get Project Usage endpoint (Claude Enterprise plan, `read:analytics` scope):

```bash
curl -G https://api.anthropic.com/v1/organizations/analytics/projects \
    -d date=2026-05-04 \
    -d starting_date=2026-05-01 \
    -d 'filter[]=email_address:ana@example.com' \
    -d "filter[]=rbac_group_id:$GROUP_ID" \
    -d order=asc \
    -H 'anthropic-version: 2026-10-21' \
    -H "Authorization: Bearer $ANTHROPIC_API_KEY"
```

**Two date modes at once.** `date` names a single UTC day (YYYY-MM-DD, from 2026-01-01 onward) and `starting_date` begins a range. Keep only one.

**Unsupported filter dimension.** `filter[]` understands `project_id`, `rbac_group_id` and `user_id`, so `email_address` gets a 400. Identify the member by the tagged `user_...` id that responses emit. Entries, up to 100, are written `dimension:value`. Repeats of one dimension are ORed and different dimensions are ANDed, so this pair means "this member and this group".

**The group value is fine.** `$GROUP_ID` may be a tagged `rbac_group_...` id, as responses and the spend-limits API emit it, or a bare group UUID. It matches users who held the group at any point in each covered UTC day. A `project_id` filter would take a `chan_...` id.

**The sort fails.** Without `order_by`, `order` (`asc` or `desc`) applies to the default field, `project_id`. That form, like an explicit `order_by=project_id`, returns 400 whenever the request has `group_by[]` or filters on `rbac_group_id` or `user_id`. Drop `order`, or sort by `attributed_list_price` or `estimated_overage_spend`. Both need `starting_date` and default to `desc`, whereas the default column defaults to `asc`. Other `order_by` values return 400.

Suggested revision:

```bash
curl -G https://api.anthropic.com/v1/organizations/analytics/projects \
    -d starting_date=2026-05-01 \
    -d "filter[]=user_id:$USER_ID" \
    -d "filter[]=rbac_group_id:$GROUP_ID" \
    -d order_by=estimated_overage_spend \
    -H 'anthropic-version: 2026-10-21' \
    -H "Authorization: Bearer $ANTHROPIC_API_KEY"
```